**Two headers are needed before a late-joining MCP server works**

Connecting an MCP connector server on turn ten of a Claude Messages API conversation, rather than on turn one, is a beta capability that takes exactly two headers. The first turns on tool definitions inside system messages and is named `inline-tools-2026-09-15`. The second is an MCP client header, which comes in two dated versions: `mcp-client-2026-09-15` and `mcp-client-2026-11-21`. Include only one of those versions, after checking which one your platform accepts. In the Python SDK, both values go in the `betas` argument of `client.beta.messages.create`:

```python
betas=["inline-tools-2026-09-15", "mcp-client-2026-09-15"]
```